A freelance developer named Tomas wants to see the errors from the recipe-scaling panel that his tool displays inside Claude Desktop. He switches between a Mac at home and a Windows laptop at a client's office, and he can't find anything in the menus for inspecting what is on screen.

The panel is an MCP App (an interface shown for an MCP tool call), and Claude Desktop's Developer Tools can help debug it once Developer Mode is on:

1. Open **Help > Troubleshooting** and click **Enable Developer Mode**. A new **Developer** menu appears in the menu bar.
2. Open Developer Tools with the keyboard shortcut for the platform: `Cmd+Option+I` on Mac, or `Ctrl+Shift+I` on Windows.

Tomas therefore presses `Cmd+Option+I` on his Mac and `Ctrl+Shift+I` on the Windows laptop, after enabling Developer Mode through the Help menu.